**The sandbox exists, but no pod has its name**

A museum audio-guide company runs a script-writing agent on self-hosted Claude Managed Agents. Its developer has the name of a suspect session's sandbox, yet the pod list shows nothing with that name.

A sandbox pod can be named differently from its `sandbox` object. The object records the pod's name in an annotation, and the same lookup works on GKE and on other Kubernetes. With the sandbox's name in `SANDBOX` and the session's agent already paused, he runs:

```bash
POD=$(kubectl -n cma get sandbox "${SANDBOX:?}" \
  -o jsonpath='{.metadata.annotations.agents\.x-k8s\.io/pod-name}')
kubectl -n cma delete pod "${POD:-${SANDBOX:?}}" --grace-period=1
```

The first command finds the pod's name where it differs. When `POD` comes back empty, the delete falls back to the sandbox's name, so the pair covers both cases. He deletes only the pod, because the `/workspace` volume goes with the `sandbox` object.